Raw-response accessors are the Anthropic SDK features for reading HTTP headers on a Claude API response, including `anthropic-organization-id` and `anthropic-workspace-id`. Each language names its accessor in its own style:

- TypeScript: `.withResponse()`
- Java: `.withRawResponse()`
- C#: `WithRawResponse`
- Go: `option.WithResponseInto()`
- PHP: `->raw`
- Rust: `.with_response()`
- Python: `with_raw_response`

Ruby is the one SDK outside this pattern. There, response headers are read with middleware, the same mechanism that exposes the request ID.